**Q: Halfway through a long Claude Code conversation I realized I need to be working in a different folder. I assume I have to quit and relaunch from there?**

You can stay in the session. Claude Code 2.1.169, released on June 8, 2026, added the `/cd` command, which moves the current session to a new working directory. It does so without breaking the prompt cache mid-session, so the cached conversation context isn't invalidated by the move. That makes `/cd` the command to reach for when a task leads you to another directory and you want to continue the same conversation. It requires version 2.1.169 or later, which `claude --version` will confirm.